**Q: Our CI runs Claude Code in `dontAsk` mode and its edit to `.npmrc` got denied despite an allow rule. What other tooling configs will hit this?**

`.npmrc` is a protected file. `dontAsk` mode denies writes to protected paths, and `permissions.allow` rules in settings files don't pre-approve them. Claude Code's protected files include these package manager, build, and tooling configs:

- `.npmrc`, `.yarnrc`, `.yarnrc.yml`, `.pnp.cjs`, `.pnp.js`, `.pnp.loader.mjs`, `.pnp.data.json`, `.pnpmfile.cjs`, `bunfig.toml`, `.bunfig.toml`
- `.bazelrc`, `.bazelversion`, `.bazeliskrc`
- `.pre-commit-config.yaml`, `lefthook.yml`, `lefthook.yaml`, `.lefthook.yml`, `.lefthook.yaml`
- `gradle-wrapper.properties`, `maven-wrapper.properties`
- `.ripgreprc`, `pyrightconfig.json`

In other permission modes, the same writes are prompted (`default`, `acceptEdits`), routed to the classifier (`auto`), or allowed (`bypassPermissions`).